A request addressed to `docs.<your-tunnel-domain>` ends up at one specific Model Context Protocol (MCP) server in your private network, and a request for another name under the same tunnel domain ends up at a different one. The choice is made by Anthropic's proxy, which runs in your network and selects the upstream server from the hostname. This per-server naming, where each exposed server has a hostname under the tunnel domain, is the addressing scheme of MCP tunnels on Claude Platform, a research preview.